`glob` and `grep` are the search tools that sit beside web search in the built-in toolset of Claude Managed Agents (beta). `glob` performs fast file pattern matching with glob patterns, so it locates files. `grep` searches text using regex patterns, so it locates matching text. Both are enabled by default once `agent_toolset_20260401` is included in the agent configuration, and a `configs` entry can refer to either one by that name.